In Claude Managed Agents, a user's instruction reaches a running session in the form of an event. A Java application first opens the session's event stream, since anything that happens before the stream opens is not delivered on it, and then posts the text:

```java
try (var stream = client.beta().sessions().events().streamStreaming(session.id())) {
    client.beta().sessions().events().send(session.id(), EventSendParams.builder()
        .addEvent(BetaManagedAgentsUserMessageEventParams.builder()
            .addTextContent("Review the auth module")
            .build())
        .build());
    // read events from stream here
}
```

The sending method in the Java SDK's beta namespace is `client.beta().sessions().events().send`, taking the session ID and an `EventSendParams`.